**We hold foreign-currency balances and some derivatives. Which period-end adjustments in the finance plugin's financial-statements skill cover those?**

Two of the eight common adjustments apply directly. FX (foreign exchange) revaluation revalues foreign-currency-denominated monetary assets and liabilities at period-end rates, so the wording covers monetary items. Fair value adjustments mark to market investments, derivatives and other fair-value items. Between those two on the list is the tax provision, which records both current and deferred income tax expense. These are items six through eight in the skill, which is published in Anthropic's knowledge-work-plugins repository. The skill says it assists with financial statement workflows and does not provide financial advice.